After a Claude Managed Agents (beta) session stream is cut off mid-turn, a Rust client needs a live feed again, the events from the gap, and protection against repeats. A new stream restores the feed, the event history fills the gap, and skipping handled event IDs removes the repeats.

```rust
let events = client.beta().sessions().events();
let mut stream = events.stream(&session.id).await?;   // live feed
let history = events.list(&session.id).auto_pager();  // the gap
```

Together these three steps make up the pattern called lossless stream reconnect.